Teams collecting OpenTelemetry data from Claude Code received more detail about tool calls in release 2.1.119, dated April 23, 2026. The size of a tool's input in bytes appeared on `tool_result` events as `tool_input_size_bytes`. An identifier for the tool use was included on both `tool_decision` and `tool_result` events, under the name `tool_use_id`.